A developer asking Claude to compare three database engines can improve the result in three ways. The prompt can spell out what a successful comparison must answer, it can request that claims be verified against several sources, and, if the question is complex, it can lay out a structured way of working. Claude's latest models (Claude 4.6 and later among them) are already effective at locating and combining material from many places. These three steps are Anthropic's recommendations for research and information gathering, meant to get optimal results from that ability.